**Keeping certain Enterprise members on the older Claude experience**

To withhold Claude's merged chat and Cowork experience from some people, order matters. First, place them in a custom role that lacks the capability, and check new roles, because their starting point of All capabilities includes it. Second, when enabling it for the organization, deselect that role in the list that appears, where all eligible roles arrive preselected. An organization that remains on by default loses the per-role exclusion on December 8, 2026 for roles with both Chat and code execution. The capability to turn off is Chat and Cowork unified.